**Our logs show a thread terminating right after the agent asked its advisor for help. Did the consultation crash?**

Not necessarily. In Claude Managed Agents (beta), an advisor is a model that the session's primary thread can consult mid-turn, and an advisor consultation thread terminates when the consultation ends. That normal ending produces a `session.thread_status_terminated` event.

The event says that a thread terminated, and several causes lead to it. Examples include:

- the thread was archived;
- the thread hit an unrecoverable error;
- the thread was an advisor consultation that finished.

Its payload carries `session_thread_id` and `agent_name`. Since an error is only one of the possible causes, use those fields to see which thread ended before you treat the event as a failure.